**Offboarding a developer from the Claude apps gateway's spend limits**

After someone leaves, part of their data in the Claude apps gateway clears on a schedule and part needs an admin's action. Spend rows age out under `admin.spend_retention_months` (default 13), and identity rows under `admin.identity_retention_days` (default 90), both enforced by an hourly sweep. A spend cap set for that individual user has no such window and remains until removed. The admin deletes it through the gateway's admin API:

```
DELETE /v1/organizations/spend_limits/{id}
```